**Freight startup here. Our quoting engine sits behind an internal API. If I describe it to Claude as a tool, does Claude Platform call it for me?**

No, your application makes that call. Custom business logic, internal APIs and proprietary data belong in user-defined client tools, where you supply a schema and keep the implementation on your side. Claude only ever receives the schema and the result that you return.

Plan for two jobs. The first is execution: when a Claude API response contains a `tool_use` block, run your quoting call with the arguments it carries and send the output back in a `tool_result` block. The second is driving the agentic loop, which means continuing to run tools and send new requests for as long as `stop_reason` is `"tool_use"`.